**Plugin added. How do I actually use what's in it?**

Type "/" or click the "+" button, and Claude lists the skills available from the plugins you've added. This works both in Claude chat and in Claude Cowork. Click any skill in the list to see its details.

Each plugin brings commands as well as skills. In Cowork, you can also run a plugin's command by typing the plugin's name and the command's name in this form, replacing both placeholders with the real names:

```
/plugin-name:command
```